**Q: A colleague told me that an `#if` guard once turned off 429 retries for some users of the Anthropic C# SDK. Did that really happen?**

It did, according to the repository's CLAUDE.md. `HttpStatusCode.TooManyRequests` is missing on netstandard2.0, and a compile guard placed around it once silently disabled 429 retries for every netstandard2.0 consumer of the SDK. An equivalent that exists on all targets would have kept the retries:

```csharp
(HttpStatusCode)429
```

CLAUDE.md gives this incident as its example for the rule that behaviour should be the same on every target and shouldn't be compiled out on one of them.